The per-edit check is the fastest layer of the Claude Code security-guidance plugin. When Claude writes to a file, the check scans the new content for known risky patterns. It makes no model call, so it adds no usage cost. The check runs after the edit lands and appends its warning to Claude's context for the next step. Each warning fires once per pattern per file per session, so repeat matches in the same file do not flood the conversation.